**I've seen "2x more accurate" attached to Claude 3 Opus in the Perplexity story. That means twice as accurate as Claude 3.5 Sonnet, right?**

No, the comparison was with an earlier model. Anthropic's customer story about Perplexity said Claude 3 Opus was 2x more accurate than Claude 2.1. It also said Claude 3 Opus outperformed its peers on most of the common evaluation benchmarks for AI systems; the wording was "most," not all. As for Claude 3.5 Sonnet, the story described it as offering intelligence similar to Claude 3 Opus. Both Claude 3 Opus and Claude 3.5 Sonnet were options that Perplexity offered its paid users.